Ramp Router, an AI router powered by Claude, routes requests by task. According to its Claude Marketplace listing, it sends each request to models that meet the performance the task needs at the right cost. The listing says the effect is that a business meets its performance requirements without paying for more capability than the work needs.